**What kinds of failure actually stop a scheduled deployment in Managed Agents? I'd like to alert on exactly those.**

Unrecoverable ones. A Claude Managed Agents deployment pauses automatically when a scheduled run fails with an unrecoverable error, with an archived environment or an archived subagent as typical examples. Recoverable failures, rate limits among them, leave the deployment unpaused.

The webhook (beta) to alert on is `deployment.paused`. It also fires when someone pauses the deployment by request, so the event alone doesn't prove that a run failed. Pair it with `deployment.unpaused`, which tells you the deployment has resumed its schedule and lets you clear the alert.